**Recipe: labelling Claude API failures for a metrics dashboard in C#**

Suppose a C# service should count its failed Claude API calls by cause. Deriving the label from words in the error message is the wrong method. The Anthropic C# SDK has an exception class for each HTTP status, and the class is what the code should test.

Each C# class name starts with `Anthropic`. The client errors are:

- 400: `AnthropicBadRequestException`
- 401: `AnthropicUnauthorizedException`
- 403: `AnthropicForbiddenException`
- 404: `AnthropicNotFoundException`
- 422: `AnthropicUnprocessableEntityException`
- 429: `AnthropicRateLimitException`

All six also inherit from `Anthropic4xxException`, which makes one shared "client error" label easy to assign. Statuses of 500 and above raise `Anthropic5xxException`, network failures raise `AnthropicIOException`, and the base class is `AnthropicApiException`.

```csharp
string label = "ok";
try
{
    // Claude API call
}
catch (AnthropicRateLimitException) { label = "rate_limited"; }
catch (Anthropic4xxException)       { label = "client_error"; }
catch (Anthropic5xxException)       { label = "server_error"; }
catch (AnthropicIOException)        { label = "network"; }
catch (AnthropicApiException)       { label = "other_api_error"; }
```

The rate-limit clause stands above `Anthropic4xxException` because a 429 is itself a 4xx and its class inherits from that parent. To count 403s separately, insert `catch (AnthropicForbiddenException)` above the same parent.

Three labels then cover the retryable categories: `rate_limited`, `server_error` and `network`, fed by `AnthropicRateLimitException`, `Anthropic5xxException` and `AnthropicIOException`. Read the `rate_limited` count knowing that the Claude API also returns 429 for a monthly spend cap, which is not retryable.